**Q: Working curl for listing Managed Agents on Bedrock? I assumed I'd just pass an Anthropic API key.**

The documented example for List Agents on Amazon Bedrock (Claude Managed Agents, beta) uses AWS credentials rather than an Anthropic key. It signs the request with AWS SigV4 and adds a version header and a beta header:

```bash
curl https://bedrock.$AWS_REGION.amazonaws.com/anthropic/v1/agents \
    -H 'anthropic-version: 2026-10-21' \
    -H 'anthropic-beta: managed-agents-2026-04-01' \
    --aws-sigv4 "aws:amz:$AWS_REGION:bedrock" \
    --user "$AWS_ACCESS_KEY_ID:$AWS_SECRET_ACCESS_KEY" \
    -H "x-amz-security-token: $AWS_SESSION_TOKEN"
```

The `--aws-sigv4` option names the Region and the `bedrock` service. Your access key ID and secret access key go in `--user`, joined by a colon, and the session token travels in the `x-amz-security-token` header.